Through a special program, a research company can use Claude Mythos models. Its product group now wants a downloadable Mac assistant for reading technical papers to call those same models from each device, with no key in the app.

App Attest, which authenticates iOS and macOS apps calling the Claude API directly, does not carry that access over. An app authenticated this way can call any Claude model that is available to all customers. It can't use models that need special access, such as Claude Mythos models, and it can't use relaxed safeguards.

The reason is that anyone can install the app. The limit therefore applies even when the organization has the access through the Cyber Verification Program or a similar program. The group picks a model open to all customers and uses the Claude for Foundation Models Swift package (beta, OS 27 betas).